**Code review: a cleanup script for a compromised MCP tunnel on Helm**

A teammate submitted this script to wipe the credentials of an archived Claude Enterprise MCP tunnel that was installed with Helm under the name `mcp-tunnel`:

```bash
kubectl -n mcp-tunnel delete secret mcp-tunnel tunnel-connect
```

**Comment 1: ask about evidence first.** If the security team needs evidence, one copy goes into encrypted offline storage before anything is deleted, and that copy is kept. The deletion covers every other backup, along with your own certificate authority (CA) if you deployed one.

**Comment 2: two names may not be enough.** `mcp-tunnel` holds the CA and server certificate that setup stored, and `tunnel-connect` holds the connect token. An install can also have `tunnel-setup` (setup token), `tunnel-ca` (your own CA) and `tunnel-tls` (your own server certificate). Names also change when a connect token or your own CA is replaced. Run this first, then edit the delete line to name every Secret found for a token, CA or certificate:

```bash
kubectl -n mcp-tunnel get secrets
```

**Comment 3: nothing verifies the result.** Add a listing, which should show nothing from this install. The exception is renewal pods, which can stay on Argo CD.

```bash
kubectl -n mcp-tunnel get pods,secrets
```

**Comment 4: a failed setup Job leaves objects behind.** If the Job or its pods appear, remove them:

```bash
kubectl delete job,sa,role,rolebinding,netpol -n mcp-tunnel \
  --field-selector metadata.name=mcp-tunnel-setup
```

On Argo CD, an object that still won't go away needs its `argocd.argoproj.io/hook-finalizer` finalizer removed, for example with `kubectl edit`. For an install with a different name, substitute that name for `mcp-tunnel` throughout.